**Q: I heard agents built with launch-your-agent can only ever produce drafts, with no real actions and no UI. True?**

No. Drafts-first is the recommendation in Anthropic's launch-your-agent skill for Claude Code, and the repository's CLAUDE.md says explicitly that it is not a "never". Gated write-actions are possible even in v0, the first version, if the founder wants them. The gating can be `always_ask`, or a paper or sandbox variant of the action.

Building a UI on top of the Claude Managed Agents agent is also fine. The skill treats that as its generated-interface extension and not as a limitation. The things it counts as hard limits are different in kind: sub-second latency and live phone calls. The skill keeps those separate from its defaults so that it doesn't undersell what can be built.